# Few-shot prompting for Text to SQL with Claude

Text to SQL is the task of turning a question written in everyday language into a structured SQL query. The Claude Cookbook guide "Text to SQL with Claude" (published September 23, 2024, written in Python with the Anthropic SDK) starts with a basic prompt and then strengthens it through few-shot learning, which means placing concrete input-output pairs in the prompt. For this task, each pair is a natural language question and the SQL that answers it. Such examples can make Claude's SQL more accurate and more consistent, particularly when queries grow complex.

The function `generate_prompt_with_examples(schema, query)` assembles five parts in a fixed order:

1. The role line "You are an AI assistant that converts natural language queries into SQL."
2. The database schema inside `<schema>` tags.
3. The example pairs inside `<examples>` tags.
4. The user's question inside `<query>` tags.
5. The instruction "Provide only the SQL query in your response, enclosed within <sql> tags."

The test database has an `employees` table and a `departments` table, and each of the three examples demonstrates a different SQL pattern against them:

```sql
-- Join with a WHERE filter: employees in HR
SELECT e.name FROM employees e JOIN departments d ON e.department_id = d.id WHERE d.name = 'HR';

-- Aggregate over a join: average Engineering salary
SELECT AVG(e.salary) FROM employees e JOIN departments d ON e.department_id = d.id WHERE d.name = 'Engineering';

-- Sorting with a limit: the oldest employee
SELECT name, age FROM employees ORDER BY age DESC LIMIT 1;
```

The notebook, which sets its model to `claude-sonnet-5-5`, tests the prompt with "What are the names and salaries of employees in the Marketing department?" The output it shows has the same join-and-filter shape as the HR example:

```sql
SELECT e.name, e.salary 
FROM employees e 
JOIN departments d ON e.department_id = d.id 
WHERE d.name = 'Marketing';
```